**CLUE in stages: from build to planned direction**

This timeline follows CLUE (Claude Looks Up Evidence), the detection and response platform of Anthropic's Detection Platform Engineering team, as told in Anthropic's article "How Anthropic's cybersecurity team built a threat detection platform with Claude Code".

1. **The build.** The team built CLUE with Claude Code over several months and had a proof of concept running in a day.

2. **A 30-day measurement.** In that period of usage, CLUE automated about 27,000 tool calls and 12,000 queries. Anthropic estimated the manual equivalent at 234 person-days (1,870 hours) and reported time savings of 5-10x over manual triage. Claude Sonnet and Opus models generated these results.

3. **The state at publication.** CLUE was reactive: an event fired and Claude investigated. Every investigation transcript was being stored, and that corpus was becoming a knowledge base Claude can query for patterns in how past investigations unfolded.

4. **An experiment under way.** The team was trying several investigation strategies in parallel and comparing their results.

5. **The direction ahead.** Anthropic said CLUE's architecture supports continuous exploration. Claude agents could hunt for suspicious patterns without waiting for a detection rule to trigger, including anomalies that match no rule the team has written and behaviors that look normal individually but unusual in aggregate. Over time, according to Anthropic, the stored transcripts give CLUE organizational memory that no human analyst could maintain.